When you want an AWS-side log of your Claude Platform on AWS requests, the tool is AWS CloudTrail, and it can capture everything routed through the AWS gateway. Plan for one blind spot. Claude Console requests that go straight to Anthropic fall outside its reach, including those from Console pages marked **No** under **Through AWS gateway** in the list of available pages. Check how a Console page is marked before you expect its activity to show up.